"We only changed the model name," says the developer of a nutrition-label checker, preparing a release that replaces Claude Sonnet 4.6 with Claude Sonnet 5.6. Her reviewer points out that the requests never state how hard the model should work, and asks whether anything else shifts silently.

Two things do. First, the effort parameter, which steers how much the model thinks, has a different default on the Claude API: `high` for Claude Sonnet 4.6 and `medium` for Claude Sonnet 5.6. Requests that omit it therefore run at a different level after the swap. Second, adaptive thinking, where the model decides how much to think, is always on for Claude Sonnet 5.6. Claude Sonnet 4.6 is described as adaptive with extended thinking deprecated, without the always-on label.

She should set effort explicitly to the level she wants and retest the checker on Claude Sonnet 5.6.